A small game studio wants Claude to edit level-configuration files and run shell commands in a Java build helper. The programmer assumes that anything this capable must be pre-release and starts typing `Beta` into the import search, although the helper calls plain `client.messages()`.

Tool use, in which Claude asks the program to perform an action and receives the outcome, has non-beta types in the Claude API Java SDK. The `Tool*` classes and the block types for tool calls and tool results all come from `com.anthropic.models.messages`:

```java
import com.anthropic.models.messages.ToolBash20250124;
import com.anthropic.models.messages.ToolResultBlockParam;
import com.anthropic.models.messages.ToolTextEditor20250728;
import com.anthropic.models.messages.ToolUseBlockParam;
```

The beta endpoint has a parallel family. Its tool classes are named `BetaTool*`, live in `com.anthropic.models.beta.messages`, and belong with `client.beta().messages()`. Since the studio's helper stays on `client.messages()`, the four imports above are the matching ones.